**How to set up an element list with the claim-chart skill (claude-for-legal)**

The claim-chart skill belongs to the Litigation Counsel plugin (`litigation-legal`) in Anthropic's claude-for-legal GitHub repository. Its reference file, `element-templates.md`, holds baseline lists of elements, the component parts of a claim, for common civil causes of action and affirmative defenses. The file warns: "These are a baseline, not the controlling law." What controls is the governing statute or the pattern jury instruction in the user's jurisdiction: CACI in California, NYPJI in New York, the federal circuit's pattern charge, or a state-specific pattern. Confirmation always comes before mapping.

The file gives Claude four steps:

1. Choose the template that matches the count as pleaded.
2. Ask the user: "Does your jurisdiction's pattern instruction add, drop, or reword any of these?"
3. Edit the list before mapping if the answer is yes.
4. Record on the chart's `_elements` sheet the template used, the pattern instruction or statute consulted, and any jurisdiction-specific modifications.

Take a count for negligence per se. At step 1 Claude pulls a four-element baseline: the defendant violated a statute, ordinance, or regulation; that violation proximately caused the plaintiff's injury; the plaintiff belongs to the class of persons the statute was designed to protect; and the harm is the type the statute was designed to prevent. Those four items go to the user for confirmation at step 2.

Sometimes step 1 finds no match, because the library covers recurring counts and is not exhaustive. In that case the mapping is done directly from the jury instruction, the statute, or the allegations in the complaint.